A solo maintainer of an open-source image decoder wants an AI agent to look for memory corruption in his parser. He has sketched the plan twice and stopped at the same place both times: he would need an isolated container for the agent to run in, and some way to spread the work across a large codebase. Neither job interests him.

He can skip both by using Claude Code Security rather than building on the Claude Agent SDK. The Claude Cookbook's vulnerability detection tutorial of April 22, 2026 presented it as a managed product: you point it at a repository, and Anthropic handles the sandboxing and the scaling. It runs the same find-and-triage capability that the tutorial assembles by hand in Python, in which one pass hunts for bugs and another re-checks them. Any real target needs authorization to assess the code, which he has as the decoder's owner.